**Which retention policy applies to traffic with a remote MCP server?**

Anthropic's standard data retention policy. When Claude talks to a remote Model Context Protocol (MCP) server from a Messages API request, the exchanged data is kept under that policy, tool definitions and execution results included. This holds even for an organization with a zero data retention (ZDR) arrangement, because such arrangements don't extend to the beta feature that makes the connection, the MCP connector.